**Is approving everything acceptable if it's only my CI pipeline?**

*My integration tests run a Claude Managed Agents (beta) session with dynamic workflows, and they stall on tool calls marked `ask`. The quick fix is a branch that says yes to all of them.*

Make that branch say no instead. A call whose `evaluated_permission` is `ask` has paused for confirmation, under `always_ask` or under `auto` with no determination. CI is unattended, and an unattended client should deny such calls. A denial still counts as an answer, so the call stops waiting.

Never write a branch that allows every call. It turns `always_ask` into always allow and removes the confirmation step the policy exists to provide. Apply the same rule to `agent.tool_use`, `agent.mcp_tool_use` and `agent.custom_tool_use` events.